Two founders making a podcast show-notes generator are about to build their first agent and can't decide whether to set up their own servers for it. One argues that owning the machines is the more serious choice, but nothing in the product depends on it.

With Claude Managed Agents (beta), the recommended starting point for anyone new or unsure is the cloud environment, the default option in which Anthropic runs an isolated container for each session. Common languages and tools come installed, so the founders have nothing to host. The Managed Agents quickstart uses a cloud environment as well. The other option, a self-hosted sandbox that you run yourself, should be chosen only if tools must run on infrastructure you control. The show-notes product has no such requirement, so the founders start in the cloud.